**Is there a separate writer object for Managed Agents sessions? I can see how to listen, not how to talk back.**

*Using the Anthropic Rust SDK. I expected something like a socket with a send half and a receive half.*

One handle does both jobs. `client.beta().sessions().events()` (beta) gives you a value with `.stream(&session.id)` for reading the session's events and `.send(...)` for posting your own. The `send` call takes `EventSendParams`, which names the session and holds the events. Note that `.events(...)` expects a list, so even a single event goes inside brackets.

```rust
use anthropic::types::beta::sessions::events::{BetaManagedAgentsEventParams, EventSendParams};

let events = client.beta().sessions().events();
let mut stream = events.stream(&session.id).await?; // read side, opened first

let event = BetaManagedAgentsEventParams::user_message("Summarize the build errors");
let params = EventSendParams::builder().session_id(&session.id).events([event]).build();
events.send(params).await?; // write side
```